`test-fixtures/corpus/threads/INC-2025.md` is a test fixture in the GitHub repository anthropics/oncall-kit, the On-Call Kit reference implementation. Its heading labels it "FICTIONAL — test fixture" and dates it 2026-06-05. The file simulates an incident chat thread: alerts-bot reports `runner-capacity` firing at 14:38, and a responder named Mel Ortiz picks it up. Ortiz rules out cloud quota, checks the autoscaler, and compares node image and driver versions against the last known good. The stated root cause is a kernel update that broke cgroup limits on one pool. The fix is a node image rollback, and the thread resolves at +55m with metrics back to baseline.